**Filling in the "license" column of our software inventory. What goes next to the Managed Agents server that we run ourselves?**

Enter "Software License Agreement: Claude Managed Agents Server". That agreement is the license for the server software of self-hosted Claude Managed Agents, the option in which you host the service and its sandboxes on a cloud account or in an on-premise data center. The text is published at https://www.anthropic.com/legal/self-hosted-managed-agents-license, so you can add that address to the same row. For the component name, the server is `cma-server`, which serves the API, runs the agent loop, and stores agents, sessions and each session's history.